A developer running a help desk assistant logs why Claude declined a request, so that the team can see which topics cause trouble. She has written three separate lookup tables: one for ordinary message responses, one for retries on another model, and one for her long-running agents.

One table is enough. Claude Platform labels a refusal with a refusal category, a value that names the kind of safeguard involved, and the API reference defines the values under `refusal_stop_details.category` on `messages`. The same values appear in two other places:

- `trigger.category` on a `fallback` block
- `stop_details.category` on a Managed Agents idle event

She can read the category from whichever field applies and pass it to a single shared function. That function should not treat its list as closed, because more category values can be added over time. A default branch covers a value that the code doesn't recognize yet.